**Q: When I define a service account with the Anthropic Terraform provider, the authorization is stored on the service account itself, right?**

No. The provider's documentation for `anthropic_service_account` says: "A service account is a pure identity: name + org. Authorization lives on whatever references it (federation rules)." The resource therefore establishes a named non-human identity and the organization it belongs to. To find the authorization, look at the things that point to the service account, namely federation rules. The resource does have an optional `organization_role` argument for the org-level role, which accepts "admin" or "developer", but the documentation still describes the service account as a pure identity made of a name plus an organization.